A real estate listing tool has a settings form where agencies type a spending limit such as 25.00 and pick a currency. The backend forwards those values unchanged when it creates an agent session, and the request comes back as a 400.

Claude Managed Agents (beta) validates the session budget strictly. The request is rejected when `max_list_cost.amount` is not a whole number of cents, when it is zero or negative, or when `currency` is anything other than `USD`. A decimal string like `"25.00"` fails the first test. The backend should convert $25 to `"2500"` and drop the currency picker. With the Python SDK:

```python
session = client.beta.sessions.create(
    agent=agent.id,
    environment_id=environment.id,
    budget={
        "type": "limit",
        "max_list_cost": {"amount": "2500", "currency": "USD"},
    },
)
```

The amount is a string with no leading zeros, which keeps float rounding out of it.